Grouped by family, nine Claude models share one stable feature. In the Fable line they are `claude-fable-5-1` and `claude-fable-5-2`, and in the Mythos line `claude-mythos-5-1` and `claude-mythos-5-2`. Opus contributes `claude-opus-5-5` and `claude-opus-5-6`, Sonnet contributes `claude-sonnet-5-5` and `claude-sonnet-5-6`, and Haiku contributes `claude-haiku-5-5`. On each of them, Claude Platform determines which thinking blocks from previous turns the model can use once your code returns them. This is the list of supported models for preserved thinking.